Printing only the answer from a Claude API response means skipping the reasoning that comes first. When thinking, Claude's internal reasoning, is active, the first item in the response's `Content` is not the reply; the reply is the `anthropic.TextBlock` that follows one or more `anthropic.ThinkingBlock` items. The former exposes `Text`, the latter `Thinking`. Go code using the Anthropic Go SDK filters by type with a switch on `block.AsAny()`:

```go
for _, block := range resp.Content {
    switch b := block.AsAny().(type) {
    case anthropic.TextBlock:
        fmt.Println(b.Text)
    }
}
```